**Q: Finished my StockPilot agent. Do I need some special command to start the submission helper, or can I just tell Claude "I'm done"?**

Saying "I'm done" is one of the intended triggers. The helper is the submit-solution skill, an instruction file for Claude in the GitHub repository anthropics/cwc-workshops, and the `description` field at the top of its SKILL.md says when to invoke it:

```yaml
description: Guide a workshop attendee through committing their starter-agent decomposition and opening a PR with their solution + workshop feedback. Invoke when the user says "submit", "I'm done", "open a PR", or asks how to share their solution.
```

Three phrases are therefore named: "submit", "I'm done" and "open a PR". A question about how to share your StockPilot workshop solution also counts as a reason to invoke the skill.